Half of an answer vanishes in a language-exchange app. The front end keeps only text at position 0 or 1 of each streamed response, on the guess that a continuation would come directly after the first piece.

The app calls the Claude API with server-side fallback, a beta (header `server-side-fallback-2026-07-01`) under which another model can take over a refused request mid-stream. The marker for that handover, the `fallback` block, occupies a content block index of its own. For a handover that interrupts the first block, the numbering runs like this:

| Index | Block |
|---|---|
| 0 | the interrupted block |
| 1 | the `fallback` block, with no deltas |
| 2 | the new `text` block |

The continuation sits at index 2, which the app ignored. The front end should check the block's `type` in each `content_block_start` event and display `text_delta` content from the new `text` block too.